**Briefing: What StudyFetch Offers Teachers and Institutions**

**Subject.** StudyFetch is a Claude-powered learning platform. This briefing covers its institutional side as reported in Anthropic's case study on the company.

**Teacher features.** Teachers can track student progress, assign targeted study materials and receive AI-powered analytics on how a class is performing. According to CEO and co-founder Esan Durrani, "Teachers have embraced StudyFetch beyond our expectations." He added that they were asking for more ways to integrate AI-powered feedback and analytics into their teaching.

**Security and hosting.** For academic institutions, StudyFetch offers enterprise-grade security and compliance. Each institution gets private cloud servers.

**Demand.** At the time of the case study, StudyFetch's educator platform was described as upcoming, and tens of thousands of teachers were waitlisted for it.

**Research on outcomes.** StudyFetch was then expanding its research initiatives through collaborations with institutions like Emory University. Emory was piloting the software in order to quantify and validate AI's impact on learning outcomes. The case study gives no results from that pilot.

**The argument made to institutions.** Durrani presents AI as a skill that students must acquire: "Today's students need to master AI just like previous generations learned word processing." When the company demonstrates this to institutions, he said, it reminds them how teaching students to use Microsoft Word or Google Docs became essential. His conclusion was, "AI is that next essential skill."